Organizers of a science conference use an agent to sort abstracts into tracks. Their app unlocks the chat box when the bulk sort ends, but the session still shows as active and the agent goes on writing.

This is the usual order of events in Claude Managed Agents (beta). The sort is a dynamic workflow run, a job carried out by many threads. When it ends, the agent gets an ending notice and takes a turn on it, and the session normally stays `running` through that turn. The run's `workflow_run.status_ended` therefore marks the end of the run, not the session turning `idle`.

The app has to allow for exceptions. An idle with `requires_action` or `retries_exhausted` can come first, and an interrupt or the session's budget can hold the notice. Any idle after the run's end should be read together with its `stop_reason`.